In June 2025, a freelance translator heard from a friend that inviting people to Claude could win a free subscription. On June 10 she wondered whether she could still take part, and whether she would first have to pay for a plan.

The promotion she had heard about was the Claude 4 Invite Sweepstakes, run by Anthropic, PBC. Claude.ai users entered it by referring new users through a unique referral link. Its entry period began on May 22, 2025 at 9am ET and ran through June 4, 2025 at 9am ET, so by June 10 she had missed it. Payment would not have been required: no purchase was necessary to enter or to win. She would have needed a registered Claude.ai account, an age of at least 18 and residence in an eligible location.